**`<plugin>:<name>`: agent names in Claude Code plugins**

`<plugin>:<name>` is the name form of an agent in a Claude Code plugin, meaning a subagent defined by a Markdown file under `agents/`. The `<name>` part is taken from the frontmatter `name` field, or from the file name when that field is missing. An agent with `name: security-reviewer` in the plugin `my-plugin` is therefore `my-plugin:security-reviewer`. A user invokes it explicitly like this:

```text
@agent-my-plugin:security-reviewer
```